Claude Sheets, the spreadsheet beta that Anthropic announced for Claude on November 10, 2026, has Claude make its edits directly in the cells of the sheet. Each change that Claude makes is outlined. According to Anthropic, the outlines are there so that the user can follow what Claude did to the spreadsheet.